**Designing a join between Security posture responses and stored attestation activities. What are the keys and the traps?**

Three pairs link these Compliance API records, and each has a catch:

- **Organization:** the response's `organization_id` equals the activity's `organization_uuid`. Don't use the activity's own `organization_id`, which has the `org_` prefix.
- **Control:** `controls[].id` equals the activity's `control`, except that an activity naming `mdm_cowork_required_organization` counts as one for `mdm_chat_required_organization`.
- **Time:** where the response shows the attestation, `attestation.attested_at` equals the `created_at` of the newest `attested`, `changed`, or `renewed` activity. Parse both values and compare them as times, not strings.